**Q: `claude plugin eval init con --bare` gets refused, and I'm not even on Windows. Why?**

Claude Code applies the same naming rules on every platform. The `name` argument of `claude plugin eval init` (v2.1.269 or later) is the name of an eval case, and the command refuses names that Windows can't store, such as `con` or any name ending in `.`, whichever system you run it on.

A valid case name also has to start with a letter or digit, and it may contain only letters, digits, `.`, `_`, and `-`. That rules out spaces and a leading dash. A name like this one fits the rules:

```bash
claude plugin eval init format-check_1 --bare
```